An old secret may still be in use by a garden-center plant advisor. Its Python service was reconfigured to log in with short-lived workload tokens, answers still arrive, but the login history in the Claude Console is empty.

A reply from Claude doesn't show that Workload Identity Federation (WIF) ran. With WIF, the SDK exchanges the service's JWT-SVID, a token issued by Idira Secure Workload Access, for an Anthropic access token, and exchanges appear on the **Authentication events** tab. A reply with no exchange listed means that the SDK used another credential.

The fix is to remove the two variables that can supply one, then try again:

```bash
unset ANTHROPIC_API_KEY
unset ANTHROPIC_AUTH_TOKEN
```

In the spiffe-helper file setup, federation is confirmed when Claude replies and the tab shows a successful exchange.